Lesson recaps at a music school come from two programs: a Python batch job and a TypeScript server behind the student portal. Both hand-assemble Google Cloud URLs to reach Claude, and the developer wants to delete that glue code.

The Anthropic client SDK supports Claude Models on Google Cloud (Google managed) through a client called `AnthropicVertex`. It moves the `model` value into the endpoint URL and sets `anthropic_version`, which is the work that the glue code was doing. The two languages install it differently.

Python gets the client from the `vertex` extra of the `anthropic` package:

```bash
pip install -U "anthropic[vertex]"
```

TypeScript gets it from a dedicated package:

```bash
npm install @anthropic-ai/vertex-sdk
```

In both programs the client authenticates with Application Default Credentials, which may need `gcloud auth application-default login` to set up.